**Q: Every model I try fails the same agent task. Could the sandbox be at fault rather than the models?**

It could. The audit checklist in Anthropic's eval-audit-and-sweep skill asks whether the environment an agent is placed in actually has what the task requires: dependencies installed, documentation present, services reachable and fixtures populated. If a task fails for every model because a package is missing, or because a fixture file was never committed, that task is measuring the environment and not the model. One caution applies when you inspect it: the checklist says to distinguish these gaps from deliberate obstacles that were built in as part of the task.